It is November, and the communications lead at a job-training nonprofit needs the letter that asks supporters for a gift before the year closes. One graduate has agreed to let the organization tell her story.

For a year-end appeal, he can use the `/donor-and-funder-relations` skill in Claude for Nonprofits, which works in Claude Cowork. He shares two things: the organization's gift records and one story from the program. The story must be one that the person in it agreed to share. Claude bases the appeal on those materials.

Afterward he reads the appeal looking for any figure or story that he didn't give Claude. If Claude can't cite a source for such an item, he cuts it from the appeal.